To check the health of the Kobiton automate plugin without changing anything, a user can run a set of read-only checks that look at its CLI (command-line interface), credentials and profile. Kobiton is a mobile testing platform, and these checks come with the Testing plugin listed in the Claude marketplace. The command that runs them is /doctor:

```
/doctor
```